**Q: What else does `mcpPersistentAlwaysAllowEnabled: false` affect in Claude Desktop? Users say Claude keeps asking about an internal site they already saved.**

That prompt comes from a change in Claude Desktop v6.28899.2 (2026-11-19). With this managed key set to `false`, Claude began asking again before it reads or acts on a private-network site saved for the built-in browser. Opening the site is the exception: Claude can still do that without asking, so `false` does not put a prompt in front of the page load itself.

The release listed one more effect. The value `false` also turns off the "Allow for all tasks" choice on tools of a plugin's remote MCP (Model Context Protocol) server that Claude Code runs.